Someone speeding up a Claude API application controls most of the process. They can pick the changes worth looking at, set the depth of the investigation, ask for frequent or rare check-ins, choose the shape of the answer and call a stop. What they cannot switch off is a small set of safeguards for the result, covering proof of a win, same-run comparison, honest null results, approvals, freshly fetched facts and combined reporting of seconds, quality and cost. These are the six fixed ground rules of `/claude-api latency-optimize` in the claude-api skill.